**Glossary: terms in a transparency log inclusion request**

These terms apply to the Access Transparency transparency log (beta), an append-only, signed record of your organization's Access Transparency events that you read through the Compliance API.

**Inclusion proof.** Evidence that one event sits at a given position in the log. It is returned by `GET /v1/compliance/transparency_log/inclusion?leaf_index={index}`.

**Leaf index.** The event's position. The Activity Feed delivers it on the event as `transparency_log_leaf_index`. Position is the only way to ask for a proof, since the endpoint cannot look anything up by activity ID. That costs a client nothing, because the index arrives with the event.

**`leaf_index` (request parameter).** A required integer of zero or more. The endpoint answers `400` if the parameter is absent or holds anything but a non-negative integer.

**`organization_id` (request parameter).** An optional string and the only other parameter that the endpoint accepts.

**`type` (response field).** Always `transparency_log_inclusion_proof`.

**`leaf_index` (response field).** The position you asked about, repeated back.

**Audit path.** The contents of `hashes`, an array of base64 sibling hashes in the Merkle tree. The first element is nearest the leaf and the last is nearest the root.

**Checkpoint.** A signed note that commits to the whole log through a root hash and states the tree size. The `checkpoint` string in the response is the latest one, and it is the one that the proof verifies against.

**Event bytes.** What you fetched from the Activity Feed. You check the audit path against these bytes.

The four response fields together:

```json
{
  "type": "transparency_log_inclusion_proof",
  "leaf_index": 41,
  "hashes": ["<base64>", "..."],
  "checkpoint": "<signed note>"
}
```